Service tiers, the legacy Claude API feature covering how requests are prioritized, are supported on seven models: `claude-fable-5`, `claude-opus-4-8`, `claude-opus-4-7`, `claude-opus-4-6`, `claude-opus-4-5-20251101`, `claude-sonnet-4-6` and `claude-haiku-4-5-20251001`. In the Messages API, using Priority Tier also requires a capacity commitment, which Anthropic no longer sells. Service tiers are not available in Managed Agents.